**Q: Walk me through what happens, in order, when the Code Review Plugin's `/code-review` command runs on a pull request.**

Anthropic's plugin works through seven steps:

1. It checks whether a review is needed, skipping closed, draft, trivial or already-reviewed PRs.
2. It gathers the relevant CLAUDE.md guideline files from the repository.
3. It summarizes the pull request's changes.
4. It launches 4 agents in parallel to review the changes independently.
5. Each issue gets a confidence score from 0 to 100.
6. Issues scoring below 80 are filtered out.
7. It outputs the review, to the terminal by default or as a PR comment with the `--comment` flag.